**Pulpit AI's customer base grew 200% after it adopted Claude, right? How long did that take?**

Yes, 200% is the figure, and it took three months. According to Anthropic's case study on Pulpit AI, the tool that turns sermons into content for pastors, the customer base increased 200% within three months of integrating Claude. The case study credits that growth to lower costs: CEO Michael Whittle said costs fell 80% overnight once Claude Sonnet was integrated into the platform, and the case study says this cost reduction fueled the rapid growth that followed.